**Q: I'd planned to treat the hillclimb `report.html` as a complete archive of every tool call's data. Any catch?**

There is one: large tool payloads aren't embedded whole. In the data that hillclimb embeds in `report.html`, any tool payload larger than 24 KB is clipped, and the report includes a pointer to the trace file in its place.

For an agent whose tools return big results, the HTML alone therefore won't hold every byte. Keep the trace files with the report, and follow the pointer when you need to inspect an oversized payload. The clipping rule applies to payloads above 24 KB, so smaller ones aren't cut by it.